A study coordinator checking a draft protocol asks whether low platelets and low hemoglobin both pause treatment. In the template hematologic toxicity table of the clinical-trial-protocol skill, from Anthropic's anthropics/healthcare repository, they are handled differently. Thrombocytopenia (low platelets) at Grade 3 (25-<50 × 10^9/L) or Grade 4 (<25 × 10^9/L) is held until platelets reach ≥75 × 10^9/L. Grade 4 restarts one level lower, as does any grade with bleeding, which must also have resolved. Grade 3 drops a level only if recovery takes more than 7 days. Grade 3 anemia (hemoglobin, Hgb, <8 g/dL) continues at the same level with transfusion as needed. Grade 4 anemia is held and transfused until Hgb ≥9 g/dL, then reduced one level. The values belong to a preliminary protocol template that requires professional consultation.